**I've used Claude Code for a while and am now moving it to Vertex AI. I heard Anthropic's webinar on this gets into login and credential issues. Is that right?**

That's right. The on-demand webinar "Ship Code Faster with Claude Code on Vertex AI," on Anthropic's claude.com site, covers getting up and running with Claude Code on Google Cloud's Vertex AI, and authentication is part of that setup material. Its listing names three specific topics. One is how the OAuth and API key authentication methods differ. Another is how environment variables behave across sessions. The third is how to avoid what the listing calls "silent auth conflicts," where "auth" is short for authentication.